Ravi, a systems administrator at a hotel chain on a Claude Enterprise plan, has told Claude's Office add-ins to stay away from one Microsoft tag. Before announcing it, he wants proof that it works.

He can test sensitivity label blocking in Claude for Excel, PowerPoint, Word, and Outlook with two items: a Word, Excel, or PowerPoint file with a blocked Microsoft Purview label that does not apply encryption, and an email with a blocked label sent from another account. He allows a few minutes after labeling them, and 15 minutes after changing the blocked-label list.

Signed in with an account in his Claude organization, Ravi opens the file and selects the email. In each case the task pane should show that Claude is unavailable. As a last check, he attaches the labeled file in another document, where it should not be uploaded.